The `/build-dashboard` command, part of the data plugin in Anthropic's knowledge-work-plugins repository, accepts styling requests for the interactive HTML dashboards it builds. A user can ask for "dark mode" or "presentation mode" to get different styling. It is also possible to request a specific color scheme so that the dashboard matches the user's brand.